# How a student can get started with Claude Academy's higher education collection

This short plan is for a student who wants to work with AI responsibly and would like a structured place to begin.

**Step 1: Open the Claude for higher education collection on Claude Academy.** It brings together courses, guides, and workflows intended to raise AI fluency throughout a campus.

**Step 2: Take AI Fluency for students.** This course helps students develop AI fluency skills they can use for learning, for planning a career, and for succeeding academically, all through responsible AI collaboration. Expect 5 lessons and 1 quiz, and reserve around 3 hours.

**Step 3: Learn the four Ds by name.** The course is built on the 4D framework, which it applies to life as a student. The four parts are:

- delegation
- description
- discernment
- diligence

**Step 4: Add Claude 101 if you also want practical training in Claude.** That course is split into 13 lessons with 1 quiz and takes about 2.5 hours, half an hour less than the student course despite having more than twice as many lessons.

A student who completes both courses spends roughly five and a half hours in total and takes two quizzes, one for each course.